**`secrets.json` and `mcpdo`**

`secrets.json` is the shared file where `mcpdo`, the experimental MCP Inspector connection client, stores tokens on a host that has no OS keychain. `mcpdo` never keeps them in memory instead, because its commands and its background daemon, `mcpdod`, are separate processes. The file is plaintext unless you supply a key.